**Support-ticket classifier on the Claude API. My sample tickets sit right under the rules as plain text, and all of them are billing complaints. What would you fix?**

Two things. First, mark the samples up: each goes in `<example>` tags and the set goes in `<examples>` tags, so Claude can distinguish them from instructions.

```xml
<examples>
  <example>Ticket: I was charged twice. Label: billing</example>
  <example>Ticket: The app crashes at login. Label: bug</example>
  <example>Ticket: Refund page won't load. Label: bug</example>
</examples>
```

Second, broaden the set. Few-shot examples should mirror your real tickets closely, cover edge cases, and vary enough that Claude doesn't pick up unintended patterns, which an all-billing set invites. This guidance covers current models, including Claude 4.6 and later and Claude Haiku 4.5.